**The console won't take the account that came with the project**

Fatima looks after cloud infrastructure for a charity. She wants Claude to act under a Google Cloud account with its own roles, so she pastes the address of the one her virtual machines use by default. The console doesn't accept it.

When a Claude Tag Google Cloud identity connection uses a service account, Claude's console accepts only addresses of this form:

```text
<name>@<project>.iam.gserviceaccount.com
```

That rules out the default Compute Engine and App Engine service accounts. Fatima instead creates a dedicated service account, which can live in any project, and grants it the roles Claude needs. She gives it no permission to mint further credentials or create keys. Its email, for example `claude@my-project.iam.gserviceaccount.com`, goes in the **Service account to act as (optional)** field, reached through **Cloud roles** on the **Federated agent access** page.